# Decision guide: which `ClaudeAgentOptions` field controls which token setting (Python Agent SDK)

Several Python Agent SDK options involve tokens, and each answers a different need.

**Should Claude think, and how much?** Use the `thinking` field, which takes a `ThinkingConfig`. Three `TypedDict` variants exist:

- Choose `ThinkingConfigAdaptive` (`"type": "adaptive"`) to let Claude adaptively decide when to think.
- Choose `ThinkingConfigEnabled` (`"type": "enabled"`) to give thinking a specific token budget. The integer `budget_tokens` is required.
- Choose `ThinkingConfigDisabled` (`"type": "disabled"`) to turn thinking off. This takes effect only where the model and provider allow it.

**Does the task as a whole need a budget?** Use `task_budget`. Its type, `TaskBudget`, is an API-side budget in tokens with one integer field, `total`, which holds the total token budget for the task. Pass a plain dict: `ClaudeAgentOptions(task_budget={"total": 50000})`.

**Does the session need a 1M-token context window?** Set `model`. A model such as `claude-opus-5-5` has that window by default, and its sessions compact near 400K tokens by default. A model that offers a `[1m]` variant reaches the window under that name, as in `claude-opus-4-6[1m]`.

**Is an SDK beta feature needed?** The `betas` field enables beta features. Its values come from the literal type `SdkBeta`, which contains a single entry, `"context-1m-2025-08-07"`.

| Need | Field | Example value |
| :- | :- | :- |
| Thinking budget | `thinking` | `{"type": "enabled", "budget_tokens": 20000}` |
| Task budget | `task_budget` | `{"total": 50000}` |
| 1M-token window | `model` | `"claude-opus-4-6[1m]"` |